Release signatures cover three artifacts of a Claude Enterprise MCP tunnel: the Helm chart, the `tunnel-gateway` image (the proxy), and the `tunnel-client` image. Anthropic's release workflow signs all of them. Helm, Argo CD and Docker do not check those signatures while deploying, so the check falls to the operator, who performs it before every install and every upgrade.